An agent that works with both GitHub and Linear needs the right token sent to each service. Claude Managed Agents settles this by URL: a credential stored in a vault (Anthropic's managed credential store) is tied to one server URL, so Anthropic matches it to the server the agent declared at that address. A second server at a different URL needs its own credential. The servers in question are MCP (Model Context Protocol) servers, which supply standardized third-party capabilities, with Asana as another example.